**Q: Looking at Canopy's colors, it seems a Bug and a Highest-priority issue share the same shade. Am I reading that correctly?**

You are. In the Canopy build plan from Anthropic's archived riv2025-long-horizon-coding-agent-demo repository, both use terracotta #BC6C25. The issue types are colored Epic purple #9B59B6, Story green #40916C, Bug terracotta #BC6C25, Task blue #2196F3 and Sub-task gray #8896A6. Priorities draw on much of that palette: Highest is terracotta, High is amber #E9C46A, Medium is green #40916C, Low is blue #2196F3 and Lowest is gray #8896A6. Purple appears only among the issue types, where it keeps epics visually distinct.